**Click-to-accept BAA for Claude Enterprise**

The click-to-accept Business Associate Agreement (BAA) is built into the flow that enables HIPAA for Claude. It lets eligible Enterprise organizations turn on HIPAA directly from organization settings, with no sales or legal cycle required. Acceptance happens inside the flow, so there is no separate document to sign and return. The BAA offered through this self-serve flow is a standard agreement and can't be modified.